**Q: I always give up on symptom diaries after a week. How does Juno track symptoms without making me fill in forms?**

Juno, an AI health assistant for chronic illness, reads symptoms out of the conversation itself, using automatic tracking built with Claude Haiku. Rating a symptom five out of ten and adding a time and probable cause is the kind of structured chore patients tend to abandon, so Juno does it for them. Someone who mentions their head hurts and wonders whether it's the coffee gets a headache logged with the time and a likely trigger. For severity, Juno learns each person's baseline way of speaking and infers how bad a day is from the words they use.